A news-summary service already has a backup model take over when Claude Fable 5.2 declines a request. Its developer wants to replace the list of backup models with the one-word setting, and wonders whether the June-dated header in the code can stay. It cannot. Refusal fallbacks are a beta feature of the Claude Messages API, and the `fallbacks` parameter has two forms with different `anthropic-beta` requirements. The array form, such as `[{"model": "claude-opus-4-8"}]`, works with `server-side-fallback-2026-06-01` or `server-side-fallback-2026-07-01`. The scalar form, `fallbacks: "default"`, needs `server-side-fallback-2026-07-01`. Guessing at another date fails, since any other `server-side-fallback-*` value returns a 400. The July value covers both forms, so the service sends this header:

```bash
-H "anthropic-beta: server-side-fallback-2026-07-01"
```

The matching body field is `"fallbacks": "default"`.